**Passing version, beta and workspace values on a vault update**

A request that changes a Managed Agents vault (a beta store of credentials for agents' sessions) can carry an API version, a list of beta names and a workspace ID, all as HTTP headers. On the Claude API's `POST /v1/vaults/{vault_id}` route, the version string goes in `anthropic-version`, the array of betas goes in `anthropic-beta`, and the workspace ID string goes in `anthropic-workspace-id`. All three are defined as optional for Update a Vault.